Rosa's job runner can inject environment variables but cannot place files on disk. She wants the MCP Inspector's stored credentials encrypted and was about to use the team's name as the password.

`MCP_INSPECTOR_SECRET_KEY` holds the passphrase itself for the MCP Inspector's file secret store, the file where credentials such as OAuth tokens are kept. The value should be generated and high-entropy, which rules out a team name.

```bash
export MCP_INSPECTOR_SECRET_KEY="$GENERATED_PASSPHRASE"
mcp-inspector --cli node build/index.js -- --method tools/list
```

The preferred alternative, where files are available, is `MCP_INSPECTOR_SECRET_KEY_FILE`, the path of a file holding the passphrase. Rosa can use only one of the two. Setting both `MCP_INSPECTOR_SECRET_KEY_FILE` and a non-blank `MCP_INSPECTOR_SECRET_KEY` is an error, so she checks that the runner's base image doesn't already export the file variable.